Finance auditors, security teams, and compliance reviewers often have to inspect how a Claude Enterprise organization is configured while leaving it untouched. A custom role can show them every page and setting that a manager of the area would see, with all controls turned off or read-only. On the role's Permissions tab, this level is called "Can view." Be careful when applying it to Analytics: there the same level lets the member take actions, so it isn't limited to reading.